**No partial output before completion in the 2025 MCP task model**

A client hoping for preview data, streamed analysis, or word that one phase of a multi-step job had finished got none of that as a result from the task model proposed for the Model Context Protocol (MCP) on 2025-10-20, because results came only at completion. SEP-1686 did outline a way forward: several result notifications or response messages associated with one task ID over the task's lifecycle. It called this idea intermediate results and deferred it to future work. The proposal is preserved as history and yields to the current specification.